**Q: My report from the inventory-planner skill has no days-of-cover figure for an item that hasn't sold in weeks. Is that a bug? Also, it's a seasonal product, so I don't want it cleared out.**

A: It's intentional. The inventory-planner skill in Anthropic's Small Business plugin tells Claude never to compute days of cover for a zero-velocity item, one with no units sold in 28 days. Nothing is selling, so nothing is running out, and the number would be either an error or nonsense. Such items are normally reported as slow movers. There is one exception that may fit your case: an item inside a season the owner has named goes on a dated watch list instead of the clear-out list.